Taking over from a colleague on leave, a lawyer inherits a configured product counsel assistant and has no idea what it knows about the company or where a given preference lives.

Running `/product-legal:customize`, a skill of the product-legal plugin in claude-for-legal, gives him an overview. The skill has Claude show a customizable map of the profile, with a one-line summary of the current value in each group. There are eight groups: Company / who you are, Launch review process, Review framework, Risk calibration, Marketing claims, People, Workflow and Integrations.

Since each group shows its present value, he can read the map to learn the setup, then pick a section or describe a change in his own words when Claude asks what to adjust.